**I'm drafting my first notebook for the Claude Cookbooks and I have lots of ideas I'd love to squeeze in. What does a good submission look like?**

Narrower than you may be planning. The Claude Cookbooks notebook best practices ask for one concept per notebook, so several ideas would mean several notebooks. Within that single concept, write clear explanations and comments, and include the expected outputs as markdown cells. There are also testing expectations. The notebook should run from top to bottom without errors, its example API calls should use minimal tokens, and it should include error handling. A focused, well-explained notebook that runs cleanly and uses few tokens is what anthropics/claude-cookbooks asks contributors for.